# Worked example: a shared counter in a Zoom App

The Zoom plugin in Anthropic's knowledge-work-plugins repository includes a shared counter in its Collaborate mode guide. The counter keeps one number in step across Zoom App instances using SDK message passing, a pattern that involves no server. Each participant connects with `await zoomSdk.connect()`, and `zoomSdk.postMessage()` delivers state directly to every connected peer.

```javascript
import zoomSdk from '@zoom/appssdk';

let count = 0;

async function init() {
  await zoomSdk.config({
    capabilities: ['connect', 'postMessage', 'onConnect', 'onMessage'],
    version: '0.16'
  });

  await zoomSdk.connect();

  zoomSdk.addEventListener('onMessage', (event) => {
    const msg = JSON.parse(event.payload);
    if (msg.type === 'count-update') {
      count = msg.count;
      render();
    }
  });

  render();
}

async function increment() {
  count++;
  render();
  await zoomSdk.postMessage({
    payload: JSON.stringify({ type: 'count-update', count })
  });
}

function render() {
  document.getElementById('counter').textContent = count;
}
```

Four capabilities are enough here. The guide's example for starting Collaborate mode uses the same `version: '0.16'` but lists seven, adding `startCollaborate`, `onCollaborateChange` and `getMeetingUUID` to these four.

Suppose two instances both show 0. When the first runs `increment()`, its local count becomes 1, it re-renders, and it posts a `count-update` message carrying 1. The second instance parses the payload, sees the expected type, overwrites its own count with 1 and renders.

That message format is the guide's general convention. Its state broadcast example sends `zoomSdk.postMessage({ payload: JSON.stringify({ type: 'state-sync', data: state }) })`. In both cases the payload is a JSON string, and the receiver's `onMessage` handler calls `JSON.parse(event.payload)` and checks `type` before applying anything.